**Finding out which credential Claude Code is using**

Being logged in with a Claude subscription does not prove that Claude Code is using it, because a key in the `ANTHROPIC_API_KEY` environment variable outranks the subscription. The active authentication method can be confirmed from within a Claude Code session, and Anthropic recommends repeating that check from time to time. The command that displays the method in effect is this one:

```
/status
```